**Browsing the organization's shared artifacts on Explore**

Opening an artifact from a link and browsing everything shared across the organization are treated differently in Claude Enterprise. A link that a colleague shares keeps working for a member whose custom roles don't include browsing. Looking through organization-wide artifacts on Explore needs a dedicated beta capability, and that capability depends on Artifacts being granted as well. In a custom role it is named "Organization artifacts in Explore (beta)." Custom roles apply only to members whose role is set to "Custom."